A tool that changes nothing in its environment, such as one that adds two numbers, can signal this to MCP clients through its `annotations` field. The signal has to be set explicitly, because the default is `false`. In the Model Context Protocol specification of 2026-07-28, the property is `readOnlyHint` in `ToolAnnotations`, set to `true`. As with every tool annotation, it may not reflect what the tool really does.

```json
{
  "name": "calculate_sum",
  "description": "Add two numbers",
  "inputSchema": {
    "type": "object",
    "properties": {
      "a": { "type": "number" },
      "b": { "type": "number" }
    },
    "required": ["a", "b"]
  },
  "annotations": { "readOnlyHint": true }
}
```